**I read through our repo's Claude API calls and found a huge uncached system prompt. Can I write "saves about 40%" in my proposal?**

A code read alone doesn't support a figure like that. With no usage and cost reports, no app-side `usage` logs and no bill total, each savings ceiling (the most a change could save) should be given as a relative bucket: largest, medium or small. An order-of-magnitude band is the other acceptable form. Your finding can still be ranked: caching that prompt might go in the "largest" bucket if the code points that way. To quote a percentage, get `response.usage` logs or a bill total. For a dollar range labeled `measured`, you need the usage and cost reports.